A systems administrator at a hotel group once rolled out an integration that failed on Monday morning for everyone. This time, linking a work app to Claude through the company's login system, he wants proof that it works before staff depend on it.

The Managed authorization setup for Enterprise-managed auth, on Claude's Team and Enterprise plans, includes a check. On the Connect step, he chooses IdP-managed, the generally available Identity source that uses the identity provider (IdP) and relies on single sign-on being enabled on Claude and the connector. He confirms the identity provider connection. He then follows the setup guide to configure Enterprise-managed auth for this connector in the identity provider and to enable managed auth in the connector's own admin settings. Finally, he clicks "Run test" to confirm the connection works.